The `bash` tool and the `text_editor` tool on Claude Platform come with schemas that Anthropic has defined, yet both are classed as client tools, meaning tools that run in the developer's application. When Claude calls one of them, the response contains a `tool_use` block describing the request. Anthropic does not carry it out. The developer's code performs the operation and reports the output back to Claude in a `tool_result` block.